# Beta or generally available: five Claude releases compared

Anthropic's Claude changelog gives release stages for many of its entries, and often names the plans or products covered. The five releases below divide into three betas and two general-availability launches.

| Release | What it does | Stage | Plans or product |
|---|---|---|---|
| Multiple Google accounts | Connects more than one Gmail, Google Calendar, or Google Drive account | Beta | Free, Pro, and Max plans |
| Voice in Claude Code | Allows a voice conversation with Claude on web and desktop | Beta | Pro, Max, Ultra, and Team plans |
| Rust SDK | Lets developers build with Claude in Rust | Public beta | Claude API |
| MCP tunnels | Connect Claude to MCP servers inside a private network | Generally available | Claude Enterprise |
| Design and Slides | Make designs and slide decks with Claude | Generally available | Claude Desktop on third-party (3P) |

The two plan-based betas overlap on Pro and Max. Free appears only in the list for multiple Google accounts, the feature that lets one chat search every connected inbox or find a time that suits several calendars. Ultra and Team appear only in the list for voice conversations in Claude Code.

The third beta is aimed at programmers. The Rust SDK (software development kit) for the Claude API uses typed requests and responses, and its stage is described as public beta.

Each general-availability launch is tied to one named offering. MCP tunnels, where MCP stands for Model Context Protocol, reached general availability on Claude Enterprise. Design and Slides reached it in Claude Desktop on 3P.